The six-step procedure for `limited` cloud sandboxes in Claude Managed Agents (beta) gets Claude API calls out of sandbox code in this order:

1. Find the keys and the code that uses them.
2. Check which organization owns each key.
3. List the calls to move.
4. Move those calls out of the sandbox.
5. Remove each API key that another organization owns from every place searched in step 1.
6. Run the search again, and confirm that no listed call and no other organization's API key is left.